**More effort for one hard afternoon**

Sanjay, a game developer, keeps modest defaults in his Claude Code settings. Today he faces a stubborn physics bug and wants a higher effort level, but the last time he edited his settings for this he forgot to change them back.

The `--effort` flag sets the effort level for the current session only:

```bash
claude --effort high
```

Its options are `low`, `medium`, `high`, `xhigh`, `max`, and `ultracode`. Which levels are available depends on the model, so not every option is offered everywhere, and `ultracode` requires Claude Code v2.1.203 or later.

On the main conversation's model, the flag overrides the `modelSettings` and `effortLevel` settings for that session. It does not persist, so when Sanjay starts plain `claude` tomorrow, his saved settings apply again with nothing to undo.